Trust in an unattended skill depends partly on whether it speaks the owner's language. Compare the jargon "Reconcile revenue recognition variances against booked commitments" with this plainer instruction:

```
Match the carrier file against what's booked and flag anything off by more
than USD 5.
```

Unfamiliar vocabulary makes the skill seem like someone else's, so the owner won't let it run alone. The build-agent skill's `gotchas.md` file, shipped in Anthropic's Small Business plugin, lists this failure as "generic business language."